How much bigger will the same prompts look on a newer model? A developer whose museum audio-guide writer runs on Claude Sonnet 4.6 is considering Claude Fable 5.1 and would rather measure than apply a rule of thumb.

The Claude API's token counting endpoint suits this because it counts under the tokenizer (the text-to-token splitter) of whichever `model` the request names. Counting one request with the current model and again with the target model isolates the difference. With the Python SDK:

```python
import anthropic

client = anthropic.Anthropic()

for model_id in ["claude-sonnet-4-6", "claude-fable-5-1"]:
    response = client.messages.count_tokens(
        model=model_id,
        system="You write museum audio guides",
        messages=[{"role": "user", "content": "Introduce the bronze age gallery."}],
    )
    print(model_id, response.json())
```

Comparing the two `input_tokens` values shows the change for this workload. Claude Fable 5.1 uses the tokenizer introduced with Claude Opus 4.7, which counts roughly 30 percent higher than models before Claude Opus 4.7, though the exact increase depends on the content. Both values are estimates.